Stopping update checks on a community skill registry while keeping its install history is possible in the Legal Builder Hub plugin from Anthropic's claude-for-legal repository. The method is to mark the watched registry `[Paused]`. Claude is instructed to offer that marker when a user wants to "remove" a registry, under the "Never delete a section" guardrail of the plugin's `customize` skill.